**Q: Is there a worked example of caching a long chat with the Claude API, where both a big document and the growing conversation get reused?**

Yes. The Claude Cookbook tutorial "Prompt caching through the Claude API", published August 14, 2024 and run on claude-sonnet-4-5 with the Anthropic Python SDK, covers this case. It held a four-turn conversation about Pride and Prejudice. The book, roughly 187,000 tokens, sat in the system prompt with a `cache_control` marker, called a cache breakpoint. A second breakpoint moved to the newest user message on every turn, so caching was incremental. In this sketch of the first request, `system_message` holds the book text:

```python
response = client.messages.create(
    model="claude-sonnet-4-5",
    max_tokens=300,
    system=[
        {"type": "text", "text": system_message, "cache_control": {"type": "ephemeral"}},
    ],
    messages=[
        {"role": "user", "content": [
            {"type": "text", "text": "What is the title of this novel?",
             "cache_control": {"type": "ephemeral"}},
        ]},
    ],
)
```